The Tella plugin for Claude, besides connecting the Tella MCP server, adds skills for work on Tella videos. Its Claude marketplace listing names what the skills cover: removing mistakes, auto cuts, layouts, Shorts, planning videos, launch and changelog videos, titles, callouts, transitions and camera moves. Removing mistakes comes first in that list and camera moves comes last.